Two changes overlap for a shipping broker's freight-quote agent: a new release of self-hosted Claude Managed Agents is half rolled out, and the sandboxes on Google Kubernetes Engine (GKE) are moving from Agent Sandbox `v1alpha1` to `v1beta1`. The migration commands are done, and the engineer wonders whether to test sessions now or to return to the release upgrade.

The upgrade comes first. Complete the part of the Managed Agents upgrade called "Start the new release" before checking the migration.

That part includes a `helm upgrade` for the sandbox chart. Run it for every sandbox chart that was neither switched to `v1beta1` during the move nor reinstalled during a recovery. The broker has three environments: one switched, one reinstalled, and one untouched, so the untouched one needs that command.

The migration check follows: a new session and an older session each run a command.